Two workspaces in one Claude Platform organization can need different amounts of work to use a customer-managed key (CMEK), a key the organization holds itself. For the one on Anthropic-managed storage, selecting the key and saving completes the job. For the one that will write to the organization's own bucket, a destination has to be connected before the key is attached, and that is done under **Storage destinations**. If a workspace uses the beta Enterprise Frontier Safeguards (EFS), the EFS setup steps for Claude Platform apply to it.